**Q: How long does it take MCP to formally review a SEP once it's on the agenda?**

A formal review of a SEP (a proposal to change the Model Context Protocol specification or its processes) takes three weeks, counted from the day the agenda is published to the day the acceptance vote ends. The agenda goes out two weeks before the Core Maintainer meeting, and reviewers comment on the SEP's pull request during the week before that meeting. The proposal is presented at the meeting, and the acceptance vote then stays open for 7 calendar days. The three weeks do not include any time the proposal spends waiting in the SEP review queue, because submitting a proposal does not guarantee review time.